**How to tune tool result clearing in the Claude API with Python**

Tool result clearing (`clear_tool_uses_20250919`) is a beta context editing strategy that removes old tool results once a conversation passes a threshold. To control it, add options to its entry in the `edits` list of `context_management`. This Python SDK request to `claude-opus-5-6` uses four of them:

```python
response = client.beta.messages.create(
    model="claude-opus-5-6",
    max_tokens=4096,
    messages=[{"role": "user", "content": "Search for recent developments in AI"}],
    tools=[{"type": "web_search_20250305", "name": "web_search", "max_uses": 3}],
    betas=["context-management-2025-06-27"],
    context_management={
        "edits": [
            {
                "type": "clear_tool_uses_20250919",
                "trigger": {"type": "input_tokens", "value": 30000},
                "keep": {"type": "tool_uses", "value": 3},
                "clear_at_least": {"type": "input_tokens", "value": 5000},
                "exclude_tools": ["web_search"],
            }
        ]
    },
)
```

1. Choose the threshold with `trigger`. Here clearing starts when the prompt exceeds 30,000 input tokens.
2. Decide how many tool uses remain afterward with `keep`. This request retains 3.
3. Set a floor with the optional `clear_at_least`. The value 5000 ensures that each clearing removes at least 5,000 input tokens.
4. List protected tools by name in `exclude_tools`. The tool named `web_search` is left out of clearing. It is the only tool in this short request, so the exclusion becomes useful once other tools, such as a text editor, are added.

Step 3 exists because of prompt caching, the reuse of a cached prompt prefix across requests. Whenever tool results are cleared, cached prefixes are invalidated and you pay cache write costs. Later requests can reuse the newly cached prefix. Pick a floor large enough that the space recovered justifies the invalidation.